Anthropic's guide "The AI investment firm" includes the step "Connect the systems and name the owners." It recommends giving Claude access to the systems that the chosen process touches. It also recommends naming an owner for three things: the skill, which records how the work is done; the eval, whose test set comes from the team's real work; and the results.